**Partial revocation of a large user profile (Claude Platform OAuth, beta)**

Revoking by `user_profile_id` is meant to end all of your app's connections on one user profile, but a profile can hold more connections than a single call can process. The outcome may be partial, with some connections ended and others still active. Finish the job one connection at a time, passing each `connection_id` to `https://auth.claude.com/v1/oauth/revoke`. The endpoint signals this condition with the error `invalid_request`.